A secrets manager is the right home for Compliance API credentials, while source control and a SIEM forwarder's configuration are places where they must never be stored. The standard to apply is the one used for production database credentials. It covers Compliance Access Keys, which are created in claude.ai, and equally Console Admin API keys, which are created in the Claude Console.